**Worked example: restoring an instruction and effort level after compaction**

A coding assistant on the Claude Messages API uses on-demand compaction, the beta (header `compact-2026-09-04`) that swaps earlier messages for a signed `compaction` summary block. Midway through the session, the application added a `role: "system"` message. It told Claude to answer in bullet points and set a per-message effort level. Earlier still, the user had attached a screenshot and a design document.

The application compacts the whole history. Three things change.

First, the system message lay inside the summarized range, so it was summarized with everything else. The bullet-point instruction no longer applies once the block replaces it.

Second, the effort level it set does not survive. Until some later message sets a level, turns use the request's top-level `output_config.effort`. Where that field is absent, the model's default is used.

Third, the screenshot and the document are gone. The summary can't carry images, documents, `container_upload` blocks, or fetched URLs.

The repair is a matter of ordering. The next request's `messages` holds:

1. The `compaction` block, exactly as returned.
2. The next new `user` turn, with the design document uploaded again because the work still depends on it.
3. A `role: "system"` message that restates the bullet-point instruction and the effort level.

The system message belongs right after that new `user` turn. It then remains in the history for all following requests. The screenshot is left out, since no later turn needs it.